During add/drop week, Jonah got off the waitlist for Evidence. He wants his study tools to know about the course, and he would like to know what telling them will set in motion.

He adds it with `/law-student:customize`, from the law-student plugin in Anthropic's claude-for-legal repository. Before writing a change, the skill has Claude explain its effect on other skills, and its example for a new class names three:

> "`/outline-builder` will scaffold a new outline for this class. `/flashcards` will add a new subject bucket. `/cold-call-prep` will ask for a seat and a topic when you invoke it for this class."

For Jonah, that means a scaffolded Evidence outline, a new flashcard bucket for the subject, and a request for his seat and topic when he invokes `/cold-call-prep` for Evidence.